**MCP connector** is one of two submission options in the developer portal for Anthropic's directory at claude.ai/directory/manage, the other being **Plugin bundle**. It submits one remote MCP server as its own connector listing. When a plugin references a remote MCP server that the developer built or runs, the developer uses both options: **Plugin bundle** for the plugin and **MCP connector** for the server, if the server hasn't been submitted yet.